**Where prefix checks are stable**

For prefix checks on thinking blocks, the feature that detects changes to content preceding Claude's returned reasoning, these platforms carry stable status:

- Claude API
- Amazon Bedrock
- Amazon Bedrock (bedrock-runtime)
- Claude Platform on AWS
- Claude Models on Google Cloud (Anthropic managed)
- Claude Models on Google Cloud (Google managed)
- Microsoft Foundry

The check concerns models with preserved thinking, such as Claude Sonnet 5.6, and requests that send thinking blocks back to them.